Backend developer Sofia has linked her team's issue tracker to Claude and switched it on in a chat. She stares at the message box, expecting to need a special command or the name of some function to get anything out of it.

Plain language is enough. A Claude connector links Claude to an outside service, and once its toggle is on in a chat (under **+** in the message box, then **Connectors** or **Plugins**), the user sends a message that needs the service. Sofia types "Summarize the open issues assigned to me" for the issue tracker. With a calendar connector, an equivalent message would be "What's on my calendar tomorrow afternoon?" Claude can ask for her approval before it uses one of the connector's tools, and she approves the call to let it continue.